**Q: I'm hand-rolling pagination for the Claude Tag API. What's the correct exit condition for my loop?**

Exit when the response has no cursor, which in the JSON is `"next_page": null`. In the Claude Tag API (beta, Claude Enterprise organizations only), `next_page` holds a cursor, a value that points to the next page, for as long as more pages remain. Send it back exactly as received in the `page` parameter (`Page` in the C# and Go SDKs) of the following request. Never parse, modify or construct one.

The number of items is not a valid stopping signal. A page of Slack channels can hold fewer channels than the limit, or zero, and still carry a cursor, so a loop that quits on a short page can miss channels.